**`AWS_PROFILE` in managed settings and console-managed Claude Code**

Setting a credential for the organization's cloud provider, such as `AWS_PROFILE`, in a computer's Claude Code managed settings keeps one Enterprise Admin Console script from running on that computer. This holds for Claude Code in the terminal even if the script's files meet the ownership or location rules. If a base URL is set, conflicts between managed settings and the console need a look as well. The script that is skipped is the **Helper script** from the console's **Connection** page.